A school timetable app in Go is gaining access to an MCP server of scheduling tools. The developer switched to `client.Beta.Messages.New` but kept the old `anthropic.ToolUnionParam` list and `anthropic.NewUserMessage` helper, and the types don't line up with the beta request.

The MCP Connector on the Claude API is beta, and the Anthropic Go SDK uses beta types for it. `Tools` is a `[]anthropic.BetaToolUnionParam`, the toolset enters through `OfMCPToolset`, and user messages come from the beta helpers:

```go
Tools: []anthropic.BetaToolUnionParam{
    {OfMCPToolset: &anthropic.BetaMCPToolsetParam{MCPServerName: "my-server"}},
},
Messages: []anthropic.BetaMessageParam{
    anthropic.NewBetaUserMessage(anthropic.NewBetaTextBlock("Show Monday's classes")),
},
```

The toolset refers to a server by name, so `MCPServers` must hold an entry named `my-server`. The same `anthropic.BetaMessageNewParams` sets `Betas: []anthropic.AnthropicBeta{anthropic.AnthropicBetaMCPClient2025_11_20}`.